**Getting Claude Code onto a Windows machine behind a proxy**

The Claude Code install script downloads through the proxy configured in Windows settings when it runs in Windows PowerShell 5.1, the PowerShell that ships with Windows. For that version, confirm first that your proxy is entered under **Settings > Network & internet > Proxy**. Next, open a fresh PowerShell window, point the two proxy variables at your own proxy, and launch the installer:

```powershell
$env:HTTP_PROXY = 'http://proxy.example.com:8080'
$env:HTTPS_PROXY = 'http://proxy.example.com:8080'
irm https://claude.ai/install.ps1 | iex
```

The variables involved are `HTTP_PROXY` and `HTTPS_PROXY`.